Some environments can't clone a plugin marketplace while Claude Code runs: certain container images and CI runners, and users who have no account on a git host. For these, populate a plugins directory ahead of time, during the build. Claude Code then registers that directory's marketplaces when it starts and reads the cached plugins in place instead of cloning them. Such a directory is called a seed, and the environment variable that locates it is `CLAUDE_CODE_PLUGIN_SEED_DIR`.